A kindergarten aide named Joy nearly skips an AI course for educators. Her school gave staff a different assistant from the one shown in the course examples, and she assumes she won't be able to follow along.

She can still take the Claude Academy course "AI Fluency for pK–12 educators." Its examples use Claude.ai, but any AI tool will work. The recommendation is simply that learners have access to an AI tool for hands-on practice. Joy should keep her school's assistant, or Claude.ai if she has it, at hand while she goes through the lessons. She can use it to practice context-rich prompting and critical evaluation in "Using AI responsibly," and to run the full workflow on a real task of her own in "Putting it all together."